Claude Haiku 5.5 sits at the bottom of the price ranking for Anthropic's latest models, and Claude Fable 5.2 sits at the top. Base prices per million tokens (MTok):

| Model | Input | Output |
| :-- | :-- | :-- |
| Claude Haiku 5.5 | From $0.10 | From $0.50 |
| Claude Sonnet 5.6 | $2 | $10 |
| Claude Opus 5.6 | $4 | $20 |
| Claude Fable 5.2 | $8 | $40 |

The Haiku 5.5 figures are starting prices. Requests sent through the Batch API are 50% off these rates.